**The `<server-name>` part of an MCP tool name**

In the Claude Agent SDK pattern `mcp__<server-name>__<tool-name>`, the `<server-name>` part doesn't always match the registered name character for character. Characters such as `.` and spaces are replaced by `_`. A Model Context Protocol (MCP) server keyed `my.server` in `mcpServers` exposes its `list_issues` tool as `mcp__my_server__list_issues`. For a server that a plugin provides, `<server-name>` takes the plugin-scoped form, which starts with `plugin_`.

```typescript
allowedTools: ["mcp__my_server__list_issues"] // TypeScript, key is "my.server"
```